**Is this plugin allowed in a Bundle?**

Not every plugin can be added to a Claude Tag Bundle through the Claude Tag API, a beta that only Claude Enterprise organizations can access. A Bundle loads plugins into Claude's sessions in Slack, and some of them can't be restored through the API once removed, such as a plugin limited to a group of members. To work out whether an addition is permitted, how entries must be handled, and what limits exist, consult the Claude Tag Bundle rules and limits.